Dmitri's team uses an MCP server for GitHub that fails now and then and works on a second attempt. He has been typing "try that again" by hand in Claude Code.

A mod's `tool.call` hook can do the retry by calling `next(e)` again. When the first result has `isError` set, the hook runs the tool a second time and returns that result:

```javascript
on('tool.call', { tool: /^mcp__github__/ }, async ($, e, next) => {
  const first = await next(e)
  if (first.isError) return next(e)
  return first
})
```

The same kind of hook can also change a call before it runs. A tool's arguments are fields of the event `e`, so the hook passes `next` a copy with different values:

```javascript
on('tool.call', { tool: 'Bash' }, async ($, e, next) => {
  return next({ ...e, command: e.command.trim() })
})
```